After a test run on one file, a developer may want pass and fail results, code coverage, performance issues and flaky tests examined, with fixes proposed from the error messages only when something failed. The plugin-dev plugin provides an example Claude Code slash command with exactly those instructions, stored as `.claude/commands/test-file.md` and called `/test-file`. Its body, where `$1` is the test file given by the user, is:

```markdown
Run tests for $1:

Test execution: !`npm test $1`

Analyze results:
- Tests passed/failed
- Code coverage
- Performance issues
- Flaky tests

If failures found, suggest fixes based on error messages.
```